Riders of a regional bus line text a number to ask about detours, and a small service built on an earlier Claude version writes the answers. The transit agency has picked Claude Haiku 5.5 as the replacement model. Its one developer has a colleague's notes from a Claude Opus 5.6 upgrade and wonders whether to adapt them.

Claude Haiku 5.5 has a document of its own, the "Claude Haiku 5.5 migration guide," which covers moving to that model from a previous Claude version. It is listed on the Claude Platform "Migration guides" page. The colleague's upgrade falls under a different guide, the one for Claude Opus 5.6, so the developer sets those notes aside and works from the Haiku guide. If something goes wrong during the move, he can contact support.